**Claude Code v2.1.204 and hook message delivery**

Claude Code v2.1.204 restored live delivery of the Agent SDK's hook messages. The affected TypeScript types are `SDKHookStartedMessage`, `SDKHookProgressMessage` and `SDKHookResponseMessage`, which report a hook starting, running and finishing. From v2.1.169 through v2.1.203, Claude Code delivered these messages in one batch after a `SessionStart` or `Setup` hook completed, not while the hook was running.